Why does the "too long" branch never fire? A developer generating assembly manuals for flat-pack playground kits put it inside an `except` block, expecting an exception whenever Claude runs out of room. Incomplete manuals keep reaching the printer.

Reaching the output limit is not a failure in the Claude Messages API. The request succeeds, and the response's `stop_reason` field reads `max_tokens`. In the Anthropic Python SDK, test for it after `client.messages.create(...)` returns, and reserve `anthropic.APIStatusError` for requests that actually failed with a 4xx or 5xx status:

```python
try:
    response = client.messages.create(
        model="claude-opus-5-6",
        max_tokens=1024,
        messages=[{"role": "user", "content": "Write the swing set manual."}],
    )

    if response.stop_reason == "max_tokens":
        print("Response was truncated")

except anthropic.APIStatusError as e:
    print(e.status_code)
```

Once truncation is detected, raise `max_tokens` or continue the response. Requests that enable Resumable Messages (beta) follow that feature's steps for `max_tokens` instead.